**Q: What should my Python tool functions return so the output fits in a tool result for Claude? Do I have to wrap it in blocks?**

Wrapping isn't required. In the Messages API, the content of a `tool_result` block (the block that carries a tool's output back to Claude) is either a string or a list of content blocks. A handler function can return a string, and you assign it straight to the content:

```python
result = {"type": "tool_result", "tool_use_id": call.id}
result["content"] = HANDLERS[call.name](**call.input)
```

In this code, `call` is the `tool_use` block being answered, and `HANDLERS` is a dict from tool names to the functions that do each tool's work. An error message for a failed call is also sent as string content, with `is_error: true` added.